A developer at an organization with customer-managed encryption keys types `/skill-name` in Claude Code, edits files, commits, and opens pull requests. The Claude Enterprise Analytics API leaves the typed skill out of skill usage. A slash command in Cowork is dropped there too, and from Cowork skill counts in user activity, while a skill Claude invoked without one would count. The edits and commits can read as zero and the pull requests as too few, in `lines_of_code`, `commit_count`, and `pull_request_count` under `claude_code_metrics.core_metrics`.